Application code that subscribes to MCP events is spared from reconnecting, removing duplicates by `eventId`, tracking cursors, and handling gaps or the `truncated` flag that marks skipped events. It also does not run poll loops, look after push streams, refresh webhooks or have to pick among the delivery modes. The non-normative guidance of SEP-3415, the MCP Events Extension created 2026-10-05, assigns all of this work to the client SDK, which performs it transparently.